EFS costs come from the cloud provider and not from Anthropic, which doesn't charge for the Enterprise Frontier Safeguards beta on Claude Platform. The provider hosting the customer's bucket bills for storage, reads, writes and key operations, along with any network transfer that applies. Transfer costs can be affected by the fact that Anthropic reads from and writes to the bucket out of its own regions.